The Claude Code error saying an MCP server "was not saved to" or "was not removed from" `~/.claude.json` means a command such as `claude mcp add` or `claude mcp remove` didn't get your change into that file. Other Claude Code processes may have kept it locked, or it may be read-only or protected by a sandbox. For a read-only or sandbox-protected file, make the file the message names writable and repeat the command, or run the command outside the sandbox.